**`SDKUserMessageReplay` events for queued commands**

`SDKUserMessageReplay` is an event type in the SDK that gained a new use in Claude Code 2.1.19, released January 23, 2026. In that version, `queued_command` attachment messages began to be replayed as `SDKUserMessageReplay` events. The replay had one condition: it took place when `replayUserMessages` was enabled.